**Q: Same domain in both the allow and deny lists of Anthropic Sandbox Runtime: the deny wins, yes?**

Yes. `network.deniedDomains` in Anthropic Sandbox Runtime (srt) is an array of denied domains that is checked first, and it takes precedence over `network.allowedDomains`. A connection matching an entry in each list is refused.

Deny entries accept the same optional `:port` suffix as allow entries, so `github.com:22` covers only port 22 on that host. The deny list additionally accepts a bare `*` for deny-all, and the port-limited form `*:22` is accepted too.